**Opting in to the effort beta on `bedrock-runtime`**

Code that enables per-message effort with a beta header needs one adjustment when it moves to the Amazon Bedrock InvokeModel API, listed as Amazon Bedrock (`bedrock-runtime`). Per-message effort is a beta that lets a system message reset Claude's effort level for later turns. The opt-in string is the same, `mid-conversation-output-config-2026-07-01`, but InvokeModel takes it in the request body rather than as a header. The body field that holds it is the `anthropic_beta` array.